**Denying a tool call from the tool runner loop in TypeScript, PHP and Java**

The tool runner is a beta helper in Anthropic's SDKs for the Claude API. It calls the API, executes your tool functions, feeds the results back to Claude and repeats. Each iteration yields the assistant message before the tools run, and some SDKs let you use that moment for a take-over: you inspect the pending tool calls, then supply the assistant message and the tool results yourself.

In TypeScript the take-over method is `pushMessages`. Here `message` is the yielded assistant message and `toolResults` is the list of `tool_result` blocks you built:

```typescript
runner.pushMessages(
  { role: "assistant", content: message.content },
  { role: "user", content: toolResults }
);
```

PHP has the same shape:

```php
$runner->pushMessages(
    ['role' => 'assistant', 'content' => $message->content],
    ['role' => 'user', 'content' => $toolResults]
);
```

Both SDKs attach a condition. The tool function is skipped only when the pushed messages hold a `tool_result` for every call in the assistant message. Pushing the assistant turn alone denies nothing, and the tools execute.

Java uses a different method, `runner.setNextParams(...)`, and taking over with it prevents the tool function from running.

Whichever SDK you use, limit the number of turns when you take over.

A take-over is possible in these three SDKs, but it is not the first recommendation for approval flows. For human-in-the-loop approval, custom logging or conditional execution, the recommended design is a manual agentic loop that you write yourself. Intercepting errors and modifying tool results are different: the runner handles both, so neither is a reason to abandon it.